A computer science instructor is preparing a lecture on why some AI coding assistants can finish a whole task while others only suggest snippets. He needs a clear design idea to put on a slide.

Anthropic's September 29, 2025 article on the Claude Agent SDK states the key design principle behind Claude Code: Claude needs the same tools that programmers use every day. That means finding the appropriate files in a codebase, writing and editing files, linting the code, running it and debugging it, and sometimes repeating these actions iteratively until the code succeeds. The method Anthropic describes is direct. It gave Claude access to the user's computer via the terminal, and found that this provided what Claude needed to write code the way programmers do. The instructor's slide can pair the list of programmer activities with terminal access as the means.